**`inference.model_fallback`: effect and cleanup**

`inference.model_fallback` is a server setting in self-hosted Claude Managed Agents that turns off model fallback when you set it to `false` and apply the change. From then on, only the models your agents name are allowed to answer. A request that a safety classifier declines ends the turn with a refusal, which is what happens on all the other inference providers. Because `anthropic` is the only provider that accepts the setting, take it out before you switch to another one.